"Skip for now," said explicitly by the user, is the one thing that lets a month-end close move forward while flagged ledger transactions are still open. Short of that, Claude's instruction is to hold at the step, having given the number of transactions needing attention and a list of them for the user to fix in the ledger. The rule is written into month-end-prep, a skill in Anthropic's small-business plugin.